Run records can disappear after a reboot, because by default they are written to a new folder in the system's temporary directory and most systems clear that location on restart. On Linux the path is `/tmp/knowledge_wiki-<uid>/runs/`, and only the user can read it. To preserve the records from the knowledge-wiki quickstart, the Claude Managed Agents tutorial in anthropics/claude-quickstarts, point them at a lasting location by setting `COOKBOOK_RECORDS_DIR`.